# Questions and answers on `x-mcp-header` for MCP SDK maintainers

These answers cover SEP-2243, the Model Context Protocol (MCP) proposal on HTTP headers for the Streamable HTTP transport (created 2026-02-04, status Final). It introduces `x-mcp-header`, an annotation that mirrors a tool parameter into an HTTP header. The SEP preserves the accepted design, and the current specification is the authority on later changes.

**Will the annotation trip an existing schema validator?**
No. By default JSON Schema validators disregard keywords they don't know, and tooling that doesn't understand this extension passes over it. The `x-` prefix follows a convention common in ecosystems like OpenAPI.

**What happens when a property is reused through `$ref`?**
The annotation comes along, as it does when schemas are composed or extended, because it is part of the property definition. Storing it elsewhere would have required synchronization logic plus a mapping scheme such as JSON Pointer or property paths.

**Do prompts and resources get custom headers too?**
They don't. `resources/read` has just a `uri`, which `Mcp-Name` already carries, and `prompts/get` describes arguments as a `{name, description, required}` array with no schema extensibility. Adding `inputSchema`-style definitions to both is listed only as a possible future extension.

**Must an SDK enforce a maximum header size?**
The SEP defines no maximum for value length, total MCP header size or custom header count. Headers are an HTTP matter, RFC 9110 specifies no such limits, and the service operator alone can pick a suitable one.

**Why not simply "omit headers exceeding 8192 bytes"?**
Any number would be too low for some deployments and irrelevant for others. Omission would force header-routing components to parse the body or reject the request, SDKs would need limit-checking code that rarely matters, and HTTP already has statuses 413 and 431.